# Code review: IAM roles and image for Claude apps gateway on ECS Fargate

The change under review deploys Claude apps gateway, which forwards Claude Code model requests to Amazon Bedrock. It adds this statement to the task role, the role whose credentials sign Bedrock requests:

```json
{
  "Effect": "Allow",
  "Action": ["bedrock:InvokeModel"],
  "Resource": ["<foundation-model-arns>"]
}
```

The change gives the execution role no Secrets Manager permission. It sets `sslmode=verify-full` in the Postgres connection string, and its Dockerfile never mentions the RDS CA bundle.

**Comment 1: the task role is too narrow.** The policy needs `bedrock:InvokeModelWithResponseStream` alongside `bedrock:InvokeModel`, and both must cover two ARN families, inference profiles and foundation models. With either family absent, Bedrock answers `403 AccessDeniedException`. Suggested replacement:

```json
{
  "Effect": "Allow",
  "Action": ["bedrock:InvokeModel", "bedrock:InvokeModelWithResponseStream"],
  "Resource": ["<inference-profile-arns>", "<foundation-model-arns>"]
}
```

**Comment 2: the execution role can't read the secrets.** The task will stop with `ResourceInitializationError` before the gateway writes any log line. Please grant the execution role `secretsmanager:GetSecretValue` on the ARNs of all three `gateway-` secrets. The same error appears when the private subnets have no path to Secrets Manager or ECR, so confirm egress as well.

**Comment 3: the image won't trust the database.** With `sslmode=verify-full`, boot exits with a Postgres TLS certificate verification error unless the image trusts the RDS CA bundle. Two Dockerfile lines are missing: one that copies the bundle into the image and one that points `NODE_EXTRA_CA_CERTS` at it. After adding them, rebuild, push under a new tag, and redeploy.